A school's essay-feedback service, written in C#, used to stop at boot when someone mistyped the name of its saved Claude login. After an upgrade it boots cleanly, then fails when the first student submits an essay.

The timing comes from the Anthropic C# SDK v13, which uses API version `2026-10-21`. A client given no credential in code looks in the environment on first use. If `ANTHROPIC_PROFILE`, the variable that names a profile, points to one that doesn't exist, the exception now comes from the first request. The constructor no longer throws it. Error handling wrapped around client construction should therefore also cover the first call, or the service can send a request at boot to surface the mistake early.

A related v13 rule applies to deployment templates that leave values blank: an empty `ANTHROPIC_API_KEY` or `ANTHROPIC_AUTH_TOKEN` counts as unset, so the client moves on to the next match.